**`ClaudeAgentOptions` with the `claude_code` preset and CLAUDE.md (Python Claude Agent SDK)**

`ClaudeAgentOptions`, imported together with `query` from `claude_agent_sdk`, holds the options for a run. Its `system_prompt` argument takes a dictionary that selects the `claude_code` preset, the system prompt used by the Claude Code CLI. Its `setting_sources` argument, set to `["project"]`, loads the project's CLAUDE.md instruction file. Messages are read with `async for`:

```python
import asyncio

from claude_agent_sdk import query, ClaudeAgentOptions

messages = []


async def main():
    async for message in query(
        prompt="Add a new React component for user profiles",
        options=ClaudeAgentOptions(
            system_prompt={"type": "preset", "preset": "claude_code"},
            setting_sources=["project"],
        ),
    ):
        messages.append(message)


asyncio.run(main())
```